**New to this. What comes first when a company wants to give its own customers Enterprise Frontier Safeguards on Claude?**

First comes a setup of your organization that you do only once: accept the terms, connect your bucket, and create your workspaces. That step is the same on every path. Enterprise Frontier Safeguards (EFS) sends a customer's safety data to a bucket that you or the customer holds, and offering it to customers is in beta and needs Anthropic's approval.

After the setup, two answers decide how you onboard customers. One is whether end users can send open-ended prompts and get open-ended output. The other is who holds the key and bucket, you or the customer. These main steps are written for Claude Platform, and cloud platforms have their own instructions.